**Giving an LLM guidance about an MCP server's tools**

A Model Context Protocol (MCP) server author may want to explain in plain language how the server and its features should be used, so that an LLM makes better sense of the tools on offer. A client can use such text by, for instance, adding it to the system prompt. SEP-2575, a Final proposal dated 2025-06-18, carries this text in the `server/discover` response type `DiscoverResult`, in the field below, which a server may omit. Consult the current specification for changes made since finalization.

```ts
instructions?: string;
```